An incoming demand letter or subpoena may come from a counterparty the company is already dealing with, or touch a subject that overlaps a matter already being tracked. Anthropic's Litigation Counsel Plugin (litigation-legal, in the GitHub repository anthropics/claude-for-legal) looks for this during each inbound triage. On finding a related matter, it raises a flag and offers to record the new item as a related_matter entry. The file it checks for these connections is `matters/_log.yaml`.